A self-hosted sandbox in Claude Managed Agents (beta), configured with `config: {type: "self_hosted"}`, runs tool execution in a container that the developer controls through a worker. It has no `/mnt/session/outputs/` directory, and the worker does not upload deliverables. The developer instead names an output directory under the working directory in the agent's system prompt, giving its full path, and gathers the files from it themselves.